Restricting which tools a Claude Code skill can access takes one line of YAML frontmatter in its `SKILL.md`:

```yaml
allowed-tools: Read, Grep, Glob
```

Saying what the skill does and when to use it is the job of the `description` field. Alongside these, the frontmatter reference in the claude-automation-recommender skills reference (claude-code-setup plugin) gives `name`, `disable-model-invocation`, `user-invocable`, `context` and `agent`.